**How many strict tools fit in one Claude request?**

*My agent on Claude Haiku 5.5 has 30 tools. Do I have to cut the list to use strict mode?*

Not for this limit, but you can't mark all 30 as strict. On Claude Mythos Preview and models versioned 5.5 or lower, a single request may include up to 20 tools with `strict: true`, the setting that constrains a tool call to the tool's schema. Tools without it aren't counted. You could set `strict: true` on the 20 tools where it matters most and leave the remaining 10 non-strict.

Other complexity limits apply alongside this one, including 24 optional parameters and 16 union-type parameters totaled across all strict schemas in the request.